**The Owner can't match one install's fingerprint to anything under Certificates on our Claude Enterprise MCP tunnel. Can we ignore that install and carry on with revoking?**

Don't ignore it if it has ever connected to this tunnel. When such an install prints a fingerprint that an Owner doesn't find under **Certificates**, or prints nothing at all, its proxy can be using an old certificate authority (CA) that the command doesn't show. Take the old CA's fingerprint from your records and add it to your list of CAs in use, so that the Owner leaves it alone.

Without a record, revoke nothing and contact your Anthropic account team. The same holds for the related cases where an old CA might still be served. A research preview tunnel follows this procedure only on release 3.0.0 or later.